**What has to be in place before a 3-day close is realistic?**

Six prerequisites are named by the close-management skill in Anthropic's finance plugin. Recurring journal entries such as depreciation, amortization and standard accruals need to be automated. Reconciliation should be continuous during the month, not all done at month-end. Intercompany elimination has to be automated as well. Pre-close activities, namely cut-off and accrual estimates, should be completed before month-end. The team must be empowered, with clear ownership and minimal handoffs. Finally, sub-systems need real-time or near-real-time integration. The skill attaches these conditions to its accelerated 3-day close, the faster alternative to its typical 5-day calendar.